Before approving a batch of talking-presenter ads, a budget-minded agency producer wants to know what one twelve-second clip at full resolution will cost and what the model's current listing says. The QuickDesign skill, from the quickdesign plugin in the anthropics/claude-plugins-community repository, gives two QuickDesign CLI commands for checking live facts about Seedance 2.0 Reference-to-Video (R2V):

```bash
quickdesign cost seedance-2.0-r2v -d 12 -r 1080p   # exact compute
quickdesign video models | jq '.data[] | select(.slug=="seedance-2.0-r2v")'
```

The first command computes the exact cost for the model, here for a duration of 12 seconds at `1080p`. The second lists the video models and pipes the output through `jq`, keeping only the entry whose `slug` is `seedance-2.0-r2v`, which shows the model's registry entry. With both results, the producer works from current values rather than remembered ones.